**Working with existing documents in pdf-lib**

"PDF Processing Advanced Reference" is the title of `skills/pdf/REFERENCE.md` in Anthropic's anthropics/skills repository. It supplements the PDF skill's main instructions with advanced features, detailed examples and further libraries, among them pypdfium2, pdf-lib and pdfjs-dist. Two of its pdf-lib examples start from files that already exist, and both treat a PDF as bytes that are loaded, changed in memory and saved as new bytes.

The first example edits a single file. `fs.readFileSync` reads the bytes and `PDFDocument.load()` turns them into a document, whose length `getPageCount()` reports. A new page of `[600, 400]` is added and text is placed on it with `drawText`. Finally `save()` returns the modified bytes, and `fs.writeFileSync` writes them to disk.

```javascript
const pdfDoc = await PDFDocument.load(fs.readFileSync('input.pdf'));
const pageCount = pdfDoc.getPageCount();
const newPage = pdfDoc.addPage([600, 400]);
newPage.drawText('Added by pdf-lib', { x: 100, y: 300, size: 16 });
fs.writeFileSync('modified.pdf', await pdfDoc.save());
```

The second example merges two files into an empty document made with `PDFDocument.create()`. Each input is loaded, and its pages move across in two steps: `copyPages` makes copies of the chosen pages, and `addPage` is called on every copy. The second argument of `copyPages` selects the pages. `pdf1.getPageIndices()` takes all of them, while the array `[0, 2, 4]` takes only those three.

```javascript
const mergedPdf = await PDFDocument.create();
const pdf1 = await PDFDocument.load(fs.readFileSync('doc1.pdf'));
const pdf2 = await PDFDocument.load(fs.readFileSync('doc2.pdf'));

const pdf1Pages = await mergedPdf.copyPages(pdf1, pdf1.getPageIndices());
pdf1Pages.forEach(page => mergedPdf.addPage(page));

const pdf2Pages = await mergedPdf.copyPages(pdf2, [0, 2, 4]);
pdf2Pages.forEach(page => mergedPdf.addPage(page));

fs.writeFileSync('merged.pdf', await mergedPdf.save());
```